**A contractor enrolled a trusted device last week and nothing appeared in our Compliance API feed. Employees' enrollments show up fine. Why?**

Compare the email domains. In the Compliance API Activity Feed, trusted-device events are tied to the member's account, not to an organization, and the feed records them only when the member's address is on a domain your parent organization has verified. The device types are `trusted_device_enrolled`, `trusted_device_credential_rotated`, and `trusted_device_revoked`. Step-up verification events follow the same rule: `step_up_authentication_succeeded`, `step_up_authentication_failed`, and `step_up_credential_enrolled`. A contractor on an unverified domain would therefore have none of these recorded. Also note that only a key for the parent organization returns these activities, and they arrive with `organization_id` set to `null`.